**`thinking: {"type": "disabled"}` worked on Claude Haiku 5.5 until I bumped effort to `xhigh`. Now it's a 400. Bug?**

That's expected. Claude Haiku 5.5 accepts `thinking: {"type": "disabled"}` only at `high` effort or below, and returns a 400 error at `xhigh` or `max`. At those levels, use adaptive thinking: omit the `thinking` field or request it explicitly, as in this Python call.

```python
client = anthropic.Anthropic()

response = client.messages.create(
    model="claude-haiku-5-5",
    max_tokens=4096,
    messages=[{"role": "user", "content": "Find the bug in: for i in range(len(x) + 1): print(x[i])"}],
    thinking={"type": "adaptive"},
    output_config={"effort": "xhigh"},
)
```

Thinking is on by default for Claude Haiku 5.5 and counts toward `max_tokens`, so leave room for it. If less thinking is your goal, lower the effort level, or disable thinking at `high` or below.